A newly appointed AI program lead has a blank spreadsheet and a mandate to move the company from Claude Enterprise to Claude Desktop on 3P, which routes inference through the company's own third-party provider. He isn't sure what to count first.

The planning phase calls for an inventory of the Claude Enterprise organization:

- Users and shared projects
- Skills the organization provides
- Connectors in use
- Access programs, restricted models, and custom roles
- Claude Code CLI users, along with the server-managed settings, cloud sessions, and claude.ai connectors they depend on

The plan also needs named people. He should assign one owner each for the cloud account, device management, identity, network, and communications and training. The AI program lead, IT, and the Anthropic account team work through this phase together.